A connection that drops after a create request has gone out leaves the outcome unknown: the Claude API might have created the resource. A timeout after sending, or a server error, leaves the same doubt. The step to take before repeating the call is to find out whether the resource is already there. For some create methods, the Anthropic Go SDK leaves that decision to the calling code by returning these errors with no retry, even when the response carries `x-should-retry: true`. The beta method `client.Beta.Agents.New()` is an example of a method that works this way.